**Q: If train scores aren't the result of an eval hill-climb, should I drop that column from the `/claude-api hillclimb` report altogether?**

Leave it in, as supporting detail. When you improve a Claude-powered app against a fixed eval, the train split holds the cases you read while iterating, and the test split is held out. The claim rests on test, so train improvement never becomes the headline.

Train earns its place in the per-round table by sitting directly beside the test column. Read together down the rounds, the two columns trace the generalization gap, the distance between performance on studied cases and on held-out ones. If they diverge round over round, state that explicitly in the report instead of leaving readers to notice it.